**New to Access Transparency here. Are we required to verify the transparency log, and can an outside auditor check it?**

Verification is optional. Anthropic maintains your organization's transparency log, the append-only signed record of Access Transparency events that is currently in beta, regardless of whether anybody checks it. Verifying is the way to confirm for yourself that committed events were not removed or altered.

An auditor can do it too. Give them an API key with the Activity Feed scope and a sample of events, and they can follow the same verification steps you would. Anthropic's open-source tool supports this with `axt-verify events FILE`, which proves each event in the file is still committed in the log.